**Calling List Bundles with curl**

List Bundles, the beta Claude API method for Claude Tag, returns an organization's Bundles when called with a plain curl request to `api.anthropic.com`. The command below includes a version header, a beta header, and an `Authorization` header that carries the API key as a Bearer token, read from the `ANTHROPIC_API_KEY` environment variable.

```bash
curl https://api.anthropic.com/v1/organizations/claude_tag/bundles \
    -H 'anthropic-version: 2026-10-21' \
    -H 'anthropic-beta: experimental-claude-tag-2026-10-21' \
    -H "Authorization: Bearer $ANTHROPIC_API_KEY"
```